**Q: I'm still learning MongoDB and spend half my day in the docs. Does the MongoDB Atlas plugin for Claude help with looking things up, or does it just touch my databases?**

It helps with lookups as well. The Claude marketplace listing for the MongoDB Atlas plugin includes a feature called "Search MongoDB knowledge." With it, you can query official MongoDB documentation and expert guidance directly from what the listing calls the assistant knowledge base. This is listed as its own feature, next to the ones for querying data, managing Atlas infrastructure, optimizing performance and building streaming pipelines.